**`code_execution_20260120` and Python interpreter state**

`code_execution_20260120` is a version of the Claude API code execution tool that adds REPL state persistence and programmatic tool calling from within the sandbox. With this version or a later one (`code_execution_20260521`), and with programmatic tool calling in use, a reused container keeps its Python interpreter state along with its files. Reuse means passing an earlier response's container ID in the `container` parameter. Claude Haiku 4.5 accepts the type but lacks both features, so there it behaves like `code_execution_20250825`.

```json
{
  "type": "code_execution_20260120",
  "name": "code_execution"
}
```